Programmatic tool calling on the Claude API pays off on jobs with many tool calls or large results. The model writes one script that makes the calls from a code execution container and reads only what the script prints, which avoids repeated sampling but adds a fixed overhead. Skip it in two cases: when the model needs to read each result before choosing the next call, and when a job makes only a few calls with small results.